Did anything happen? A developer at a plant nursery's inventory app ran a certificate refresh on the main Docker machine and got a line about skipping. He worries that the command failed.

His Claude Enterprise MCP tunnel runs on Docker Compose, with a server certificate issued by the setup component. The renewal runs in the deployment directory of the first host, and never on an added host:

```bash
docker compose run --rm -T setup renew-cert --output=dir:/data --renew-before=720h
```

The log tells him the outcome:

- `certificate renewal completed successfully` means that the renewal worked.
- `not yet due for renewal; skipping` means that more than 30 days remain.

His certificate simply has over 30 days left. After a real renewal, he copies the new certificate to any added hosts. Research preview tunnels need release 3.0.0 or later for these steps.